**I keep my rubric lines loose on purpose, things like "data looks good", so the grader in Claude Managed Agents can weigh everything holistically. Isn't that more flexible?**

The grader doesn't work holistically. In a Managed Agents (beta) outcome, it scores every rubric criterion independently, so each line must be gradeable without help from the others. A line such as "data looks good" names nothing specific to check, and vague criteria like that produce noisy loops.

State what can be verified in the artifact. "CSV has a numeric `price` column" is the style to copy: it names the file type, the column and the property. Go through the Markdown rubric in your `user.define_outcome` event and rewrite each impression as an explicit condition of that kind.